Putting a gateway between a self-hosted Claude Managed Agents server and the Claude API carries one risk for new models. The gateway may pass model calls along yet not serve the model list, which is where the `anthropic` provider looks for models released after the server. Agents naming such a model can then be rejected on save with `model is not supported`. If you see that error under `anthropic`, check whether a gateway is named in `ANTHROPIC_BASE_URL`.